**Q: The `AnthropicVertex` constructor in the Python examples takes only a project and a region. No secret anywhere. How does it log in?**

**A:** It relies on Application Default Credentials, which are Google Cloud credentials that you set up outside the code. The Anthropic SDK client for Claude Models on Google Cloud (Google managed) uses them to authenticate, which is why this is enough in Python:

```python
from anthropic import AnthropicVertex

client = AnthropicVertex(project_id="MY_PROJECT_ID", region="global")
```

If those credentials aren't set up yet, you might need to run this gcloud CLI command:

```bash
gcloud auth application-default login
```

The credentials must belong to an identity whose IAM role includes the `aiplatform.endpoints.predict` permission, such as Agent Platform User (`roles/aiplatform.user`).